A student-run radio station uses Claude to draft show notes, and its volunteer developer has two worries: a runaway loop sending too many requests, and a bill larger than the club can afford. He set one cap for the project's workspace in the Claude Console and ticked both worries off his list.

Only one of them is handled so far. A Claude Platform workspace has two kinds of limit, spend limits for cost and rate limits for request traffic, and the Console sets them on different pages. Configuring a workspace's spend limit is one task, and configuring its rate limits is a second task on another page.

To cover both concerns, the developer visits each page and sets the matching limit for the show-notes workspace, then checks that both values were applied to that workspace.